From cURL, the CLI or Rust, the way to compact a growing Claude API conversation is to let Anthropic's servers handle it through server-side compaction. The client-side alternative, set with `compaction_control`, is out of reach in all three cases for the same reason. It runs inside an SDK's `tool_runner` helper, so plain HTTP offers no direct equivalent, and neither the CLI nor the Rust SDK includes such a runner.